For `console.url` (`CMA_CONSOLE__URL`), a self-hosted Claude Managed Agents server needs an address that uses `https` and has no path, such as `https://cma.example.com`. This is the address where people open the console on the server, and alert emails link to it. The `https` rule has a single exception: plain `http` works when the host is `localhost` or a loopback address.